**Decision guide: check the side effects before signing out, deleting or switching off**

Three actions covered by the Claude Code 2.1.323 changelog affect more than the thing in front of you. Claude Code is Anthropic's agentic coding tool, and this guide describes behavior as of that version.

**Are you about to run `/logout` in a background session?**
Run it only if you want a full sign-out. In earlier versions the command had no effect in a background session. It now behaves as in a terminal: every session on the computer is signed out, stored MCP logins and plugin secrets are deleted, and the session ends.

**Are you about to delete a cloud session in Claude Code on the web?**
Read the Delete dialog first. It now carries a warning when deleting the session will pause scheduled tasks that run in it. Two other web additions came in the same release. A failure notification is sent when a scheduled task's run can't start because its settings require a sandbox that isn't available where it runs. The repository picker for new sessions on a self-hosted environment also offers No repository.

**Are you an admin about to turn off Claude Tag for the organization?**
Expect a confirmation step. Its dialog says what stops, so use it to decide whether to proceed. If what you want is Claude Tag's network events, the Network events tab of the Activity page now has a Scope filter for downloading one scope's events instead of the whole organization's.